Usage limits is a Claude Code error category. It covers `You've hit your session limit`, `You've hit your weekly limit`, `You've hit your Opus limit` and `You've hit your Sonnet limit`. It also includes `Usage credits required for 1M context`, `Server is temporarily limiting requests`, `Request rejected (429)` and `Credit balance is too low`. Spend-limit messages belong here too, for example `You've hit your monthly spend limit` and `This request exceeds your group's budget`.